**Model Context Protocol (MCP)**

The Model Context Protocol, abbreviated MCP, is a protocol that connects Claude to external services and data sources. Its defining benefit is that a developer does not have to write tool schemas manually to make the connection. Two kinds of programs take part: MCP servers, which expose tools, resources and prompts, and MCP clients, which consume what those servers expose.